Feedback & Error Handling is the last of four criteria that the Claude Academy lesson "Discernment for user experience" lists for evaluating an AI-built interface. The criterion has two parts. One is whether the interface acknowledges user actions. The other is whether it explains what to do when something goes wrong. Learners in the "AI Fluency for Builders" course apply it when critiquing the clinic app they rebuilt with AI.